# CMEK behavior compared across Anthropic products

Customer-managed encryption keys (CMEK) let your own key wrap the data keys that encrypt your stored data at Anthropic. What one key covers depends on the product you use.

| Product | Unit a key protects | Reuse of keys |
|---|---|---|
| Claude Platform | A workspace | One key can serve several workspaces |
| Claude Platform on AWS | A workspace | One key can serve several workspaces |
| Claude Models on Google Cloud (Anthropic managed) | A workspace | One key can serve several workspaces |
| Claude Enterprise | The whole organization | The organization can have only one key |

The specific data that a key protects also varies from product to product.

Two further rules hold for Claude Platform and Claude Enterprise.

The first concerns sharing a key across organizations. A key is tied to an organization by carrying its Anthropic organization ID, so a key used by more than one organization carries the ID of each. A company with one Claude Platform organization and one Claude Enterprise organization that shares a key between them puts both IDs on it.

The second concerns geography. For these two products, Anthropic processes every encryption operation in US regions. Placing the key outside the US is allowed and adds some latency. The CMEK setup page for each key management service names the regions with the lowest latency.